The Darwinbox MCP server, which connects Claude to the Darwinbox HR platform, lists these leave, attendance and shift tools among others in its Claude marketplace entry: `darwinbox_apply_leave_encashment`, `darwinbox_apply_optional_holiday`, `darwinbox_apply_short_leave`, `darwinbox_apply_work_from_home`, `darwinbox_apply_outduty`, `darwinbox_apply_shift_change`, `darwinbox_apply_shift_change_regularize`, `darwinbox_apply_shift_swap`, `darwinbox_apply_weeklyoff_change` and `darwinbox_apply_assign_shift_weeklyoff`. Whether a user can call them depends on the modules and tool visibility configuration the organization has enabled.